**Wording for browser calls skipped after a failure**

*When I skip the remaining browser calls in a turn, I've been replying "skipped due to previous error". The wording is up to me, right?*

The wording is fixed. For the browser use tool, a call that goes unrun because an earlier call in the same turn failed has to be answered with exactly this text:

```
Not executed: an earlier action in this turn failed.
```

Two more fields belong on that `tool_result`: `is_error` set to true, and the `toolset_name` copied from the skipped call.

This matters when you run the beta browser toolset from the Anthropic Python or TypeScript SDK in a loop you wrote yourself. The SDK's tool runner, which can handle the agentic loop for you, sends this same answer, so a manual loop that follows the rule matches it.